Google Play shows the final prompts when someone cancels a Claude Pro, Max, or Ultra plan that was bought on Android, where the device handles both the subscription and the payment. Getting there takes four steps in the app: the side menu, the gear (or initials or photo) at the bottom, "Billing," and "Manage subscriptions." This sequence applies to plans purchased through Claude for Android.